**Briefing: how Launch stage startups lose product-market fit**

**Context.** Anthropic's Founder's Playbook holds that no problem in the early startup lifecycle is harder than finding product-market fit. Once a company reaches the Launch stage, the challenge becomes holding on to it. The guide flags four failure modes to watch: technical debt coming due, the founder becoming the bottleneck, security and compliance ceasing to be deferrable, and expansion before the company is ready. This briefing covers the last three.

**Founder bottleneck.** Warning signs include one-hour decisions that take a week, a backlog of support requests that only the founder can answer, and operational tasks that depend on the founder's memory. The recommended response is to audit everything the founder personally handles and identify what can be systematized, what can be delegated and what still deserves founder attention.

**Security and compliance.** Vulnerabilities that were theoretical with a handful of beta users become real exposure in production. Requirements that a prototype escaped take effect the moment the startup handles customer data, processes payments or sells into regulated industries. The playbook recommends a systematic security and compliance review before production scale arrives, not after. Whatever the review surfaces is to be treated as required remediation, "not a suggestion," ahead of the next wave of users.

**Premature expansion.** The guide says new markets and funding opportunities can be "where product-market fit goes to die." Moving too early into a meaningfully different market adds user behaviors, compliance requirements, payment infrastructure and baseline expectations for which the product was never designed. The variables multiply until the company cannot interpret its data clearly, and the original user base may be neglected in favor of an unproven audience.